88% of executives planned to put more AI investment into their teams during the year in question, and 53% of industries were using more AI than in the year before. The first number counts executives and their plans, while the second counts industries and year-over-year usage. Both figures are PwC's, and Anthropic cites them in the foreword to "The enterprise AI transformation guide for retail."